**Two fixes needed on an env-var credential I made in the Console: the API wants the key in the request body, and I'd like to rename the variable. One update call?**

Only the first fix is an update. On a Claude Managed Agents (beta) `environment_variable` credential, `injection_location` controls whether the secret is substituted into request headers, bodies or both, and it can be changed on the existing credential. Console-created credentials are header-only by default, so `POST` the credential with:

```json
{"injection_location": {"body": true}}
```

Fields merge individually on update, which leaves `header` as it was. The variable name, `secret_name`, is immutable: renaming means archiving the credential and creating a new one. If you want both changes, set `injection_location` on the new credential, remembering that on create any field you omit from that object defaults to `false`.